**Q: Someone pasted a long hex string from Sentry into our chat with no other context. I think it identifies an event, but I have no idea which project it came from. Can the API tell me?**

It can, provided you know the organization. The Sentry REST API has an organization-level lookup that takes an event ID, a 32-character hex value, and resolves it to its project and its issue:

```
GET /api/0/organizations/{org}/eventids/{event_id}/
```

This endpoint appears in the reference for the sentry-api skill in Anthropic's claude-tag-plugins repository. `{org}` is the organization slug. Once you have the project, you can fetch the event's full payload from `GET /api/0/projects/{org}/{project}/events/{event_id}/`, which needs the project slug in its path.